An HVAC contractor's morning inbox holds a filter question, a reminder about numbers he promised, and several other requests. He wants each handled in the way that suits it.

The reply-drafting reference of the inbox-manager skill, in Anthropic's Small Business plugin, gives Claude patterns for six email types: a routine question, scheduling, a promise coming due, an unhappy customer, something that can't be answered, and declining.

A routine question is answered and closed with no preamble:

```
Hi Marisol,
Yes — the filter size for that unit is 20x25x1. Any hardware store carries it.
Swap it every three months and you'll be fine.
Thanks, Ray
```

A promise coming due is acknowledged by name, and the draft does not pretend it is a fresh conversation:

```
Hi Tom,
Said Wednesday and here it is. Numbers attached.
Thanks, Ray
```